A legal operations manager must work out who still has to sign off before a new AI policy takes effect. Drafts from the policy-starter skill of the ai-governance-legal plugin (Anthropic's claude-for-legal repository) end with an adoption checklist. Claude is told not to invent its items but to pull them from the governance team and escalation section of the practice profile, the plugin's record of how the team works. Typical items are:

- review by the GC or managing partner, by IT/security, and by HR (for enforcement and training sections);
- board or executive committee approval, if required;
- training materials and an announcement drafted;
- effective date set;
- review cadence calendared (annual is typical);
- the policy added to the profile's `## AI policy commitments` section once adopted.

Reviewer names are flagged `[review — name]`.